**Q: What is D&B Finance Analytics in the Claude marketplace, and can anyone just add it and start using it?**

D&B Finance Analytics is a Claude marketplace listing described as "Commercial credit decisioning and portfolio risk workflows for AI." Its stated purpose is to enable AI-powered credit decisioning, portfolio monitoring and risk management workflows that draw on D&B data and analytics. The listing has an "Add to Claude" option, but adding it is not enough: a note on the listing says it requires a D&B Finance Analytics license. Without that license, you don't meet the stated requirement for using it. Inquiries go to anthropicleads@dnb.com, the contact address the listing gives.